**Thinking blocks with empty text still go back**

An empty-text thinking block is part of the assistant turn it arrived in, and it has to be returned with that turn on Claude models with preserved thinking, such as Claude Sonnet 5.5. Skipping these blocks is one cause of failing the prefix check, the Claude API's validation of thinking sent back in later requests. Rebuilding a saved conversation is a separate cause, and it has a fix of its own.